**Decision guide: what Claude for Manufacturing onboarding does with a named system**

During the Systems step, the `onboarding` skill of the Claude for Manufacturing plugin tells Claude how to respond according to what the user names.

**Is it Microsoft 365, Oracle NetSuite, Infor M3 or Autodesk Fusion?** These are the plugin's four supported connectors, and a named one is tested right away. The test establishes what is live and what the connector actually returns for this account. It checks reachability and shape only, so no business data is pulled.

**Is it NetSuite?** A standard schema should not be assumed for any connector, and NetSuite is the main case because each customer customises it heavily. Claude is to read back the record types and a sample of the fields that really arrived.

**Did the user say only "Infor"?** Claude asks which product. Support covers M3 alone, and Infor CloudSuite Industrial and Infor LN are separate products that are treated as named systems.

**Is it any other system?** Claude takes the name as given and explains that the data will run on exports for now. It runs no search, gives no setup steps and does not bring up `custom-connector` at this stage. Connector options wait for Step 12, which covers every system in a single pass.

**Does connecting require a login or an administrator?** The skill forbids Claude to connect anything on the user's behalf or to accept a credential in the conversation. Credentials belong in connector settings. When a connector depends on an admin action that the plant person cannot perform, Claude spells out exactly what to request and whom to ask.